Having just created a tunnel route called `auth`, a rail-freight developer assumes that the login page and the issuer both belong on it. Dispatchers will use a wagon-allocation MCP server from Claude Enterprise through an MCP tunnel, and the identity provider is private.

In **Tunnel OAuth configuration**, the connector setting that holds the OAuth URLs, neither field needs that hostname. **Authorization endpoint** can't be under `tunnel.anthropic.com`, since a browser can't load a tunnel hostname. It takes the `https://` sign-in URL, public or on the corporate network, with the host and port that members' browsers use, such as `https://sso.example.corp/authorize`. **Issuer** takes the `https://` identifier found in the server's metadata and tokens. An internal value such as `https://sso.example.corp:8443` is fine, because Claude uses it for validation and doesn't connect to it. Both values are fixed after the Owner adds the connector.